**How to Build and Share an Agent in ClickHouse Cloud**

ClickHouse Cloud, a fully managed analytical database, lets users build agents without code. The feature involved is ClickHouse Agents, which is built into ClickHouse Cloud and powered by Claude. The outline below follows what the product's Claude Marketplace listing describes.

1. **Write instructions.** You define the agent by writing instructions for it, and no code is required.
2. **Add skills.** Skills are the second thing you give the agent, alongside its instructions.
3. **Connect tools with MCP.** MCP (Model Context Protocol) is the means of attaching tools to the agent. This step matters because the tools that the agent calls are the ones you have configured.
4. **Ask a question in natural language.** The listing calls this "Agentic Analytics". You ask in ordinary words and get answers, charts and artifacts drawn from live data.
5. **Let the agent work.** Once it has a request, the agent interprets what you intend, plans its steps, calls your configured tools and hands the results back to you.
6. **Share it with your team.** Agents are shared under your ClickHouse Cloud permissions. According to the listing, ClickHouse Agents lets you ship agents that your whole team can use.

Setting up the agent takes instructions, skills and tool connections. Using it takes conversation, and you write neither SQL nor orchestration logic yourself.